**Q: Zoom Probe SDK teardown: which calls?**

Four calls make up the stop and cleanup step, according to the probe-sdk skill in the Zoom plugin from Anthropic's knowledge-work-plugins repository:

- `stopToDiagnose`
- `stopToDiagnoseVideo`
- `releaseMediaStream`
- `cleanup`

This is the sixth and last step of the skill's common lifecycle pattern for the Probe SDK, Zoom's SDK for client-side device, network and browser diagnostics. It comes after the targeted audio and video diagnostics and the comprehensive network diagnostic have run, the final report has been produced, and readiness gates have been applied.